Before approving a trial, a platform engineer named Hana has one question for the colleague proposing AI agents for their repositories: where does all of this run, and whose rules apply to it? Her team has spent years setting up its GitLab environment and does not want a parallel system with separate controls.

GitLab's listing on the Claude Marketplace addresses this in one sentence: "Everything runs inside your GitLab environment, against your code and your controls." The statement follows the listing's description of GitLab Duo Agent Platform, which orchestrates Claude-powered AI agents, and GitLab Orbit, which keeps those agents grounded in project context. Read for Hana's case, the listing says three things: the location is her organization's GitLab environment, the material worked on is her organization's code, and the governing controls are her organization's own.